**Same exemption, different person entering the setting**

Who records how an organization is used depends on where the company runs Claude. A Claude Platform company answers a prompt in the Verification Portal while finishing setup for Enterprise Frontier Safeguards, a beta program. A company on Claude Platform on AWS or Claude Models on Google Cloud (Anthropic managed) isn't asked, and has to contact its account team or support. In both cases, an eligible organization that ends up marked for internal use receives the data retention exemption, which opens supported Covered Models under Legacy zero data retention that it already has.